Sign-in for Claude Desktop on AWS, Google Cloud, or Microsoft Foundry uses the same work account that employees use for everything else. Anthropic lists IAM Identity Center, Workforce Identity Federation, Microsoft Entra ID, or any OIDC (OpenID Connect) provider such as Okta. Its June 22, 2026 announcement says there are no shared keys to rotate and no cloud credentials on end-user machines.